When an employee leaves a Claude Enterprise (claude.ai) organization, the Admin API steps depend on whether they had joined. Start by searching on their email address, which in the Python SDK is `client.organization.users.list(email="departing@example.com")`. An empty result for someone who was invited but had not yet joined means the thing to withdraw is their `pending` invite, found by listing invites. A matching member supplies the `id` for `DELETE /v1/organizations/users/{user_id}`, which removes them and puts any seat they held back in the pool.